For faster Claude output on Microsoft Foundry, match the model to the hosting option. Claude Mythos 5.2 and Claude Fable 5.2 run at the higher speed on the version hosted on Anthropic, whereas Claude Opus 5.5 does so on the version hosted on Azure. Each case uses the Messages API and has available status. The higher speed comes from fast mode, whose Foundry model IDs carry a `-fast` ending.